A game studio's build engineer, Kenji, wanted Claude Code to stop asking before it deleted its own working directory inside a disposable VM. He added `CLAUDE_CODE_EVEN_MORE_DANGEROUSLY_SKIP_PERMISSIONS` to the `env` block of a Claude Code settings file, restarted, and got the same prompt as before.

The variable was in the wrong place. Claude Code takes it only from the environment it is launched in, and a settings file's `env` block is ignored for it. Kenji should set it in the shell and start `claude` from that same shell:

```bash
export CLAUDE_CODE_EVEN_MORE_DANGEROUSLY_SKIP_PERMISSIONS=1
claude --permission-mode bypassPermissions
```

The variable turns off the prompt for Bash `rm` and `rmdir` commands on critical paths in `bypassPermissions` mode, and it needs Claude Code v2.1.311 or later. Because `rm -rf ~` could then run unasked, it suits only an isolated environment he can afford to lose.